**Q: My older script has `"Task"` in `disallowed_tools` to stop subagents. Newer examples say `"Agent"`. Are those two different tools?**

They're two names for the same tool. In the Claude Agent SDK, the subagent tool is named "Agent". It was named "Task" before claude-agent-sdk 0.2, so your script uses the older name.

On version 0.2 or later, refer to it as "Agent". The Claude Cookbook's Python observability example does so when it restricts an agent to tools from MCP (Model Context Protocol) servers:

```python
from claude_agent_sdk import ClaudeAgentOptions

options = ClaudeAgentOptions(
    model="claude-opus-5-5",
    disallowed_tools=["Bash", "Agent", "WebSearch", "WebFetch"],
)
```

Check which claude-agent-sdk version you have installed to know which name applies to your code.